**We're porting a service from the Claude API to Claude Models on Google Cloud (Anthropic managed). Will I need to rewrite request bodies, stream handling or response parsing?**

You can keep all three. On Claude Models on Google Cloud (Anthropic managed), the request body, streaming and the response match the Claude API. The `anthropic-version` and `anthropic-beta` headers are also the same, so code that sets them stays in place.

One exception deserves a check before you migrate: request size. Messages requests and Token Counting requests have a lower size limit here than on the Claude API, so compare your largest payloads with the request size limits listed in the API overview.

Otherwise, the differences concern addressing and access: the project-scoped base URL, a Google access token in place of an API key, and the workspace ID in the URL.